**`Enter` on a failed row in Claude Code agent view**

Pressing `Enter` on a background session's failed row in agent view recovers the session when its terminal host process, the process running the session's terminal under the background service, has died. Claude Code restarts the session on a fresh host process and resumes the conversation. Rows that run a shell command are the exception and can't be restarted this way.